Translators at a subtitling studio attach whole seasons of scripts to long Claude conversations. The developer notices that the longest sessions never appear in the screening logs, though Claude answered them.

The likely cause is a body size limit. Inference hooks, available only to Claude Enterprise organizations, sends transcripts to the AI security server untruncated. The model's context window keeps bodies under about 10 MB in practice, but the protocol allows up to 64 MiB. Common defaults are far lower: nginx `client_max_body_size` is 1 MB, and Express `express.json()` is 100 kB. A rejected body counts as a webhook failure. Under **Allow the request** failure handling, the oversized prompt then reaches the model uninspected, which fits the gap in the logs. The developer should raise the limit in both the proxy and the body parser, sizing for 64 MiB to cover what the protocol permits.